Board prep falls due the same week every quarter, so building the exec variance slides can be made a recurring Claude Cowork task that works from the newest variance workbook. Such tasks are set up by opening Scheduled in the Cowork sidebar or by starting a prompt with the `/schedule` command, as in: "/schedule Every Monday at 9am, if a new variance workbook is in FY26-Close/Board-prep, build the three exec slides from it and write the .pptx to that folder."